**Just made a "Design" group through the Claude Enterprise Admin API and `role_ids` is `[]`. Did the request half-fail?**

No, that is the normal starting state. `POST /v1/organizations/rbac_groups` creates a group from a `name` and gives it no roles and no members, so an empty `role_ids` array is expected. The new group is marked `source_type: "direct"`, the kind that the API is allowed to modify. The `name` has to be between 1 and 255 characters, and the key needs `write:rbac_groups`. In Python:

```python
client = anthropic.Anthropic()

group = client.beta.organization.rbac_groups.create(name="Design")
print(group.id, group.name)
```

To populate it, send existing organization members' `user_id` values to `POST /v1/organizations/rbac_groups/{rbac_group_id}/members`.